**Q: A customer is nervous about paying for my app's Claude API usage from their own organization. What control do they keep, and can any customer do this?**

Linked billing, the beta feature (header `user-profiles-billing-2026-10-01`) that lets customers pay for Claude usage in your app through their own Claude organization, gives them two controls in the Claude Console. They can set a spend cap for your app, and they can unlink your app.

Eligibility has a condition: Linked billing works for customers whose organization pays Anthropic directly for API usage. Ask your customer how their organization pays for API usage before you plan around the feature.